**Why a settings hook in a Claude Code mod returns a whole object**

When one mod supplies settings to another, the supplied data has to be a complete object and never an array. The reason lies in what the calling mod receives: either the entire thing, or the single `key` it requested, picked from what was supplied. This is how Claude Code resolves a mod's `$.settings.read` call after a `settings.read` hook, the event handler for settings reads, answers with `{ value }`.